Before rolling Claude Code cloud sessions out to his team, Omar, an engineering manager, asks what a freshly created environment can connect to without anyone touching the settings.

A new cloud environment uses **Limited** network access with the **Allow package managers** checkbox checked. That combination lets sessions reach the default allowed domains, a list that spans Anthropic services, version control hosts, container registries, cloud platforms, language package registries and more. Because the list is tied to that checkbox under **Limited**, Omar should look at both settings when reviewing an existing environment.

One exception applies. Where an organization has the unified HIPAA configuration applied, the network access rules for that configuration are the place to check which domains sessions can reach.